The mechanical receipt is what the orchestrator must report after merging the gap inventory shards in Anthropic's Claude Code Migration Kit. It is the output of `wc -l` run on the merged inventory file, and a narrated total is not accepted in its place. The gap inventory prompt gives its reason from experience: Run 2's narrated total didn't reconcile. In the prompt's words, "the count is the audit."